**`claude attach`, `claude logs`, and `claude stop`**

These Claude Code shell commands act on one background session, a conversation that keeps running without a terminal attached. `claude attach` attaches to the session in the current terminal. `claude logs` prints the session's recent output. `claude stop` stops it, and `claude kill` is accepted for the same action.

```bash
claude attach <id|name>
claude logs <id|name>
claude stop <id>
```

The first two take an ID or a name, with names requiring v2.1.290 or later, while `claude stop` takes the short ID.